On his Mac, a bioinformatics analyst named Chen has Claude Code run the same shell steps every week. After updating, one step asks for approval and another doesn't run at all. He suspects a faulty install.

The behavior matches three deliberate changes in Claude Code 2.1.326, each tightening how shell commands are handled. On macOS, some Bash commands that ran before now ask first or are refused. In auto mode, some shell commands that ran before are now stopped. And in Code Mode, the `$` shell helper refuses some values with an error; when that happens, nothing runs.

Each change affects some commands or values, not all of them. Chen can narrow down which one he hit by noting whether the step was a Bash command on macOS, ran in auto mode, or went through the `$` helper in Code Mode.